**Q: `awsAuthRefresh` or `awsCredentialExport` for Bedrock in Claude Code?**

Choose by where your refresh flow puts the Amazon Bedrock credentials. If it writes to the `.aws` directory, use `awsAuthRefresh`:

```json
{
  "awsAuthRefresh": "aws sso login --profile myprofile"
}
```

If it prints the credentials instead, use `awsCredentialExport`, whose command prints AWS credentials as JSON:

```json
{
  "awsCredentialExport": "/bin/generate_aws_grant.sh"
}
```

The two also run at different times. Claude Code runs the `awsAuthRefresh` command only after the current credentials fail a check against STS. It always runs the `awsCredentialExport` command when that key is set, without checking the ambient credentials first. Both keys take a shell command line and can go in any settings file.